**Q: New to Claude Code mods. I want a note in the transcript whenever Claude actually changes an `.mdx` file, not when it only tries to. How do I run code after the tool?**

Use a `tool.call` hook that awaits `next(e)`, does its work, and returns what `next` gave it. Awaiting `next(e)` waits for the permission check and the tool. A refused or failed call has `deny` or `isError` set on the result, which tells you whether anything changed.

```javascript
on('tool.call', { tool: ['Edit', 'Write'] }, async ($, e, next) => {
  const result = await next(e)
  const changed = !result.deny && !result.isError
  if (changed && e.file_path.endsWith('.mdx')) $.ui.log('Claude changed ' + e.file_path)
  return result
})
```

Nothing is logged for other kinds of file, or for refused or failed calls. Claude's view of the call stays the same, because the hook returns the result it received.